Suppose a prompt was sent to the Claude API before an organization enrolled, and an Anthropic reviewer views it afterward. An event for that view might show up in the Compliance API feed, or it might not. The date on which the content was written matters: coverage is for content written on or after the enrollment date. Retroactive coverage is therefore possible but not promised under Access Transparency.